Ten blocks read from cache, five processed fresh, one new entry written: that is the outcome of the second turn when a conversation on the Claude Messages API grows from 10 blocks to 15. The first turn found no prior entries and wrote one at block 10. The second looked at block 15, found no match, stepped back to block 10 for the hit, handled blocks 11 through 15, and stored an entry at block 15. Both requests placed their `cache_control` breakpoint on the last block, relying on the lookback of Claude prompt caching.